**`--require-digests` (MCP Inspector CLI)**

`--require-digests` tightens the skill check that `--verify` performs in the Model Context Protocol (MCP) Inspector CLI, and it is used together with that flag. When a skill advertises no digests, the run exits `9`. Without `--require-digests`, the same skill is reported as unverifiable and the run exits `0`. In this command, `<server>` abbreviates the server target along with its `--transport` or `--config`/`--server` flags:

```bash
mcp-inspector --cli <server> --method skills/list --verify --require-digests
```